**Q: How much does prompt caching actually save with Claude?**

Anthropic gives two figures on its Claude Platform page, both for long prompts. Prompt caching can reduce costs by up to approximately 97%, and it can reduce latency, the time spent waiting for a response, by approximately 60%. The cost figure is an upper bound ("up to"), both numbers are approximate, and both are Anthropic's own claims. As for what the feature is for, Anthropic describes prompt caching as a way for developers to give Claude background knowledge and examples while bringing down cost and latency on those long prompts.